Command arguments, the values passed when a Claude Code slash command is invoked, are the better choice than the AskUserQuestion tool in four cases, according to the command-development skill in Anthropic's plugin-dev plugin. They suit simple values such as file paths, numbers and names; inputs the user already has; scriptable workflows that should be automatable; and fast invocations where prompting would slow things down.